Choosing one part of Claude Managed Agents over another does not alter its compliance status, because one rule spans every sub-feature of this beta product. An agent that uses only file tools such as `read` and `edit` from the built-in agent toolset falls under the rule just as an agent with the full toolset does. The rule is that Managed Agents is not eligible for HIPAA.